An agent is revising a dataset against its rubric when the requester changes priorities, and the running outcome (the graded goal) is no longer wanted. Claude Managed Agents (beta) lets the client pause it and reuse the session: the outcome gets the result `interrupted`, the session goes `idle`, and a different outcome or a plain conversational turn can follow. The event to send is `user.interrupt`. It will not help if the session is paused at its budget, since an interrupt sent then is accepted but ignored.